**Does the Claude API validate the thinking blocks I return, or does it accept whatever I pass in `messages`?**

It validates them when the model has preserved thinking, as Claude Opus 5.6 and Claude Sonnet 5.6 do. Every request that carries thinking blocks back to such a model goes through a prefix check, which compares each block with the content that came before it.

Two kinds of change make the check fail. The first is a change to `system`, to `tools`, or to an earlier message after Claude produced the block. The second concerns the blocks themselves: a thinking block that sat between others was left out or moved. A failed check might or might not return a 400 error, depending on the model.